**The QuickBooks connector I have in Claude is marked "[Retiring]". I assume I can still send invoices with it for now?**

Yes, you can. Until it retires, the "[Retiring] Intuit QuickBooks" connector still lets you send invoices, estimates and payment links from Claude. It also still retrieves information, so you can get reports, bills, customers, payroll and loan details. That availability has an end date. The connector leaves the directory on Dec 22, 2026 and stops working in January 2027. To keep using QuickBooks in Claude, you are told to connect Intuit QuickBooks, or Intuit Accountant Suite [Beta] if you are an accountant.